The error dashboard for an IT helpdesk chatbot shows no failures, but employees report unanswered questions. The bot uses Claude Fable 5.2 on Microsoft Foundry (hosted on Anthropic).

Error rates don't include classifier refusals, the HTTP 200 responses returned when a safety check declines a request. On Microsoft Foundry (hosted on Anthropic), they are available in the Messages API on 12 models:

* Claude Fable 5.2, Claude Fable 5.1, Claude Fable 5
* Claude Mythos 5.2, Claude Mythos 5.1, Claude Mythos 5
* Claude Opus 5.6, Claude Opus 5.5, Claude Opus 5
* Claude Sonnet 5.6, Claude Sonnet 5.5
* Claude Haiku 5.5

Because Claude Fable 5.2 is covered, the developer should log every response whose `stop_reason` is `refusal`. A second count should record responses served by a fallback model, another model sent the same request, with an alert on the gap between the counts.